To let Claude Code look up a Slack conversation, query BigQuery or pull logs from Sentry, it has to be linked to those tools. That link is an MCP server, the tool integration that Claude Code uses for existing services. Register one from the command line with `claude mcp add`. If you prefer editing configuration, the `"mcpServers"` block in `settings.json` is the other place to add it.